# Review: a runbook for wrapper script faults on Claude Code self-hosted runners

An operator drafted these checks for a self-hosted environment, where Claude Code cloud sessions run on runners inside the company's network (public beta on Team and Enterprise plans). The fleet uses a wrapper script around each session's process, and `runner.log` is the captured runner log.

```bash
# 1. Calls fail about 30 minutes in
grep 'WARNING:' runner.log | grep -E 'NOT delivered|reports that its stdin has closed'

# 2. Session fails with "No error output reached the runner"
grep 'child debug log preserved at' runner.log
```

**Comment on check 1.** The patterns are correct. Please explain the cause in the runbook: the runner rotates the short-lived `CLAUDE_CODE_OAUTH_TOKEN` over the session's stdin, so a wrapper that severs stdin blocks the new token, and calls start failing around the 30-minute mark. Add the version condition too. This check requires Claude Code v2.1.352 or later on the runner and in the session.

**Comment on check 2.** Tell the reader to pick the line for the failed session and open the file at the path it gives. The line may be absent. Each session's child process writes its own debug log, and the runner keeps a failed session's log on disk and prints its path only when it was started without `--remove-session-state`. Mention that the runner also shows the tail of that log alongside the failed session in claude.ai/code.

**Missing step.** Check 2 diagnoses one failure but leaves the next one just as silent. A wrapper script or a `command` hook should keep its stderr attached, so that error output appears the next time a session fails. Add that as the follow-up action.